**Two unknowns to settle ahead of rollout**

How many user profiles will an offering need, and which of your customers may it serve? Both answers depend on whether customers have open-ended use of Claude or the product reliably limits the instructions, the output, or both. For that reason, decide before serving anyone with Enterprise Frontier Safeguards (EFS) or zero data retention (ZDR, on certain models). Claude Platform names the two possible outcomes promptable and non-promptable.